**Specification: a per-session token report for Claude Managed Agents**

**Purpose.** Show which sessions, and which threads within them, consume the most tokens, using OpenTelemetry spans exported by the Claude API.

**Row key.** Each report row is one value of `anthropic.session.id`, gathered across traces. The trace ID was rejected as a key, because an application that sends a later request from a new root trace splits the session over several traces.

**Drill-down key.** With multiagent orchestration on, a session can have several threads. Expanding a row groups its spans by `gen_ai.conversation.id`, which holds the session thread ID. The drill-down sorts by start time so that a thread reads as a transcript.

**What a turn contains.** Under each `anthropic.session.turn` span are a span per model request, a span per outcome evaluation, and a span per tool that the API runs, except in the cases that the tool span reference lists. A `bash` call, for example, is shown as `anthropic.tool_use bash` with `gen_ai.tool.name = bash`. The report lists tool spans for context and takes no tokens from them.

**What is summed.** Usage can repeat on several spans of a request. The report adds `gen_ai.usage.input_tokens` and `gen_ai.usage.output_tokens` from three API spans only: `anthropic.model_request`, `anthropic.compaction`, and `anthropic.session.outcome_evaluation`. The one SDK span that ever counts is `anthropic.messages.create` with the kind `CLIENT`, and only for requests that have no API spans.

**Out of scope.** Usage per Developer API key is not derived from this report, because spans are not a complete record of API usage. That view, which helps to reveal a leaked key, comes from the Usage and Cost Analytics API with results grouped by `api_key_id`.